**Scope of the SEP-2640 per-skill limits**

The per-skill limits in SEP-2640, the MCP Skills Extension proposal created 2026-04-23 (status Final), are 512 resources and 16 MiB. They bound a host's exposure to a single skill only. They do not say how many skills a server may serve or how many a host must accept. The listing returned by `skills/list` may be arbitrarily large, and that is one reason hosts retrieve skill files only on demand.